**Reading the response when you list an environment's work**

Code that parses a listing of work items from the Claude API finds the items themselves under `data`, where each entry is a `BetaSelfHostedWork`. Beside that array sits `next_page`, a pagination cursor whose value is either a string or null. The object that wraps both fields is named `BetaSelfHostedWorkListResponse`, and it is the return type of List Work Items, the beta call made with `GET /v1/environments/{environment_id}/work`.